A game studio's build lead has stored a login for the studio's ticket tracker in Claude Tag and plans to store one for GitHub. He asks what sessions can actually do with each, and whether they are limited to reading.

Once a credential is added to a Claude Tag Bundle (a Bundle holds credentials for the sessions that use it), those sessions can reach the credential's hosts and paths with any HTTP method. Claude Tag adds the credential to those requests. For the tracker, access is therefore not limited to GET.

There is an exception in an Anthropic-hosted environment. There, this does not apply to Claude's fetch tool, and it does not apply to API requests and Git operations on GitHub. If the studio's sessions run in such an environment, he should not expect a Bundle credential to be added to that traffic.